**Something to click through instead of a wall of text**

A training coordinator wants new hires to explore a leave-accrual example by changing the numbers, not by reading three paragraphs. She wants to try the idea herself first, and she assumes she must begin a long task with a workspace folder to get anything interactive.

Claude Desktop on Claude for Government covers this with artifacts. An artifact is an interactive page that Claude writes and that the Claude Desktop application displays on the user's device. It is shown outside the sandbox, the local virtual machine that runs shell commands and model-written code.

Artifacts are available in both Chat and Cowork. She can ask for the page in a simple Chat conversation, or request it during a longer Cowork task. Claude creates artifact files in the user files directory, which is `~/Claude` by default.